**Is the rename different on Kubernetes and Docker Compose?**

*We run self-hosted Claude Managed Agents both ways and want one restore procedure.*

The SQL is the same, and both run it while connected to the `postgres` database. The current database gets its `_upgraded` name first, and then the restored one takes the original name. On Kubernetes, a database administrator runs:

```sql
ALTER DATABASE <database> RENAME TO <database>_upgraded;
ALTER DATABASE <database>_restored RENAME TO <database>;
```

On Docker Compose, one command in the old Compose directory does both, with variables that the container sets:

```bash
docker compose exec -T postgres sh -c 'psql -U "$POSTGRES_USER" -d postgres \
    -c "ALTER DATABASE $POSTGRES_DB RENAME TO ${POSTGRES_DB}_upgraded" \
    -c "ALTER DATABASE ${POSTGRES_DB}_restored RENAME TO $POSTGRES_DB"'
```

On Kubernetes, stop the dispatcher, sandboxes, and servers beforehand.